Type conversion is the first encoding rule in SEP-2243, the Model Context Protocol (MCP) proposal on HTTP headers for the Streamable HTTP transport (created 2026-02-04, Final). It turns a tool argument into a string before the client mirrors it into an `Mcp-Param-{Name}` header. A `string` is used as-is. An `integer` is written as its decimal representation, such as `42` or `-7`. A `boolean` becomes lowercase `"true"` or `"false"`. Parameters of type `number` cannot be mirrored at all. Changes made after finalization are found in the current MCP specification, not in the SEP.